A team lead at a mobile game studio has inherited responsibility for the company's API keys. She wants first to see which keys exist and then to modify one of them from a script.

The Claude API's Organization endpoints cover both tasks. List API Keys is a GET request on the collection:

```
GET /v1/organizations/api_keys
```

Update API Key is a POST request to the path of one key, where `{api_key_id}` is replaced by that key's ID:

```
POST /v1/organizations/api_keys/{api_key_id}
```

Listing uses the bare `api_keys` path with no ID, while updating names a single key in the path. The update method is POST; a GET on that same per-key path retrieves the key's information instead of changing it.